`ant apply` is a command of the `ant` CLI for Claude Platform. It reads files from your repository and creates or updates the Claude API resources they describe. Six kinds are covered: agents, environments, skills, memory stores, deployments, and vaults. Because the definitions are files, a change to a resource passes through the same review as a change to your code. The command needs CLI version 1.30.0 or later.